**What to send back after a Claude response pauses**

After a Claude API response pauses in the middle of a block, the half-written block should stay out of the follow-up request, since the API replays it on resume. The follow-up repeats the original request, adds an assistant message made of only the blocks that completed, and puts the token from the paused response in `resumption`. That is the resume step of the beta feature Resumable Messages.